**`PostToolBatch` (Claude Code hook event)**

`PostToolBatch` is a Claude Code hook event that runs a single time once every tool call in a batch has resolved. It fires before Claude Code sends the next request to the model. The event has no matcher, so unlike tool-name events such as `PostToolUseFailure`, it offers no matcher for selecting particular tools.